Only the 2-3 brand attributes most relevant to the content type and audience need priority, because a single piece does not have to show every trait. Each piece is still checked against all "We Are" attributes (what the brand is) and all "We Are Not" boundaries (lines it should never cross). A crossed boundary calls for revising that specific passage, and a missing attribute calls for a natural place to express it. These are Claude's instructions in the brand-voice-enforcement skill of Tribe AI's Brand Voice plugin.